Anthropic's "The enterprise AI transformation guide for retail" states in its foreword that AI is already transforming retail operations. It marks out the range of that change with two examples. In the first, better demand forecasting reduces inventory carrying costs, meaning what a retailer spends to hold stock. In the second, personalized experiences increase on-site conversion rates.